Sandboxes connect to the egress gateway of self-hosted Claude Managed Agents at its proxy port, and the server learns that `host:port` from `egress.gateway_proxy_address`. The gateway presents a key to the server, and the file holding that key is located by `egress.gateway_key_file`. The gateway also has a certificate authority, whose PEM certificate is found at the path in `egress.ca_cert_file`. None of the three is optional when `egress.gateway_enabled: true` is set, and setting any of them without it stops the server from starting.